**Q: What exactly is Juno, the health app built on Claude?**

Juno is an AI health assistant for people living with chronic illness. Users talk to it each day, by voice or by text, about how they are feeling. Juno combines those conversations with the medical history and biometrics that users bring in, and produces two things from them: patterns in the person's symptoms, and summaries ready to hand to a doctor. Both its voice agent and its text agent run on Claude, Anthropic's family of AI models.